"I'm already logged in and that account was connected months ago, so I'm done, right?" writes the operations head of a sports-scheduling platform, looking at a page that AWS just opened. The company is arranging for leagues' Amazon Bedrock requests to go unretained.

The steps still apply. For zero data retention (ZDR) for end customers on Amazon Bedrock, an admin who can accept the terms has 10 minutes after the Anthropic Verification Portal opens to do the following in that browser:

1. Sign in to the chosen organization, even if the browser is already signed in.
2. Link the AWS account, even if it's already linked to this organization. Choose **Customer use** if the portal asks what the account is used for.
3. Accept the **Platform Zero Data Retention terms**.

If the company has already accepted those terms, linking the account is enough.